**Our team lead keeps describing Claude Code cloud sessions as "async development." What does that look like in practice?**

It describes the rhythm of the work. In a cloud session, where Claude Code runs on cloud infrastructure against a GitHub repository, you hand over a bigger piece of work in one go. Claude then works through it on its own, and you come back afterward to look over the finished result. You and Claude are not taking turns in real time, which is what makes the workflow asynchronous. In a local session in a terminal or editor, you would typically wait for each response and review it before sending the next request.